**Updating a memory only if its content matches a known hash**

A client of the beta Memories API for Claude Managed Agents memory stores can make an update depend on the memory's content matching a hash, supplied in `content_sha256`. A mismatch normally produces HTTP status 409, after which the client should fetch the memory again and repeat the request. A mismatch does not cause failure when the stored `content` and `path` are already exactly what the update asks for; that request succeeds. The object providing this check is `BetaManagedAgentsContentSHA256Precondition`.